A key-policy problem on Claude Platform on AWS shows up as an error on the request that attaches the encryption key, because the key is validated against the Workspace at that moment. Further conditions apply to an organization's own AWS KMS key: it has to be single-Region and share the Workspace's Region, and one held outside the Workspace's AWS account can be attached only through an update to an active Workspace. The key's ARN is the value stored in the Workspace's `external_key_id`, an attribute listed by the `anthropic_workspaces` data source of the Anthropic Terraform provider.